**Why is `amount` zero for some customers' requests?**

*I'm calling the cost endpoint of the Usage and Cost Analytics API for our linked billing customers, and `amount` comes back 0 even though they clearly ran requests. Is this a bug?*

No, that's the expected value. In linked billing (beta), Anthropic bills a linked customer's Claude Console organization directly for requests you mark as customer-paid. On the cost endpoint, `amount` is your platform's own cost before credits, so it's 0 for any request your customer pays for. The other field, `list_amount`, gives the cost at list price whoever pays. Read `list_amount` as a list-price figure only, because a platform never sees what the customer actually pays. The Usage and Cost Analytics API is also in beta.